A freelance translator wrote two tools that list and read glossary files on his computer. Before wrapping everything into an installable package, he wants to poke at the server himself and see how those tools behave.

The build-mcpb skill, from the mcp-server-dev plugin in anthropics/claude-plugins-official, tests the server before packaging by running it directly over stdio with the MCP inspector:

```bash
npx @modelcontextprotocol/inspector node server/index.js
```

Here `node server/index.js` is the server's launch command, and the inspector is the tool for poking at it. This works because an MCPB server (a local MCP server bundled with its runtime) is, from the code's perspective, identical to a local stdio server; packaging is the only difference. In the skill's testing sequence, this step comes before validating the manifest and packing the bundle.